**Q: A Claude Code prompt to publish my artifact had an extra line about editing a file on disk. What am I agreeing to if I approve?**

You're approving two actions at once. An artifact is the live page Claude Code publishes to claude.ai, and its publish prompt can contain a sentence like this:

```text
Also makes 1 edit to that file on disk.
```

It means Claude is changing the artifact's file and publishing it in a single step. After you approve, the order is fixed: Claude Code publishes the page first, and then it writes the change to your file.